Consider a client that watches a Claude Managed Agents session in a self-hosted environment and sees it go `idle` with stop reason `requires_action` and no error event. If the session has memory stores attached, one may have failed to mount at claim time, which makes the SDK worker (`EnvironmentWorker` in Python, TypeScript or Go) fail the work item. The session won't explain this, and it doesn't report background-sync failures either. Both kinds of failure are written to the worker's logs.